UI5 Modernization, the claude.com marketplace plugin for modernizing SAPUI5 and OpenUI5 applications, can integrate Chrome DevTools MCP (Model Context Protocol) for automated browser testing. Its listing describes this integration as optional and mentions it alongside the plugin's three verification modes, which are named full autonomous, half autonomous and manual.